# Troubleshooting: `ValueError` on connect after upgrading the Claude Agent SDK for Python

**Symptom.** An application that passes a list to `ClaudeAgentOptions.skills`, the option that enables skills on the main session, stops connecting after an upgrade to version 0.2.129 or later and raises `ValueError`.

**Cause.** Version 0.2.129 introduced a breaking change that validates skill names at connect time. A name is rejected when it contains any of these:

- parentheses or commas
- control characters or surrogate code points
- wildcards (`*`, `:*`)
- a leading `/`
- surrounding whitespace

Two of these cases were already broken before the change. A name with leading whitespace or a leading `/` built a rule that could never match, so the skill was disabled with no message. If the error points at such a name, the skill was not working earlier either. Remove the stray space or slash.

**Fix for wildcards.** Both `skills=["*"]` and `skills=["plugin:*"]` now fail. Replace them with `skills="all"`, which enables every discovered skill, or with a `Skill(...)` rule in `allowed_tools`.

```python
from claude_agent_sdk import ClaudeAgentOptions

# Raises ValueError at connect time on 0.2.129+
broken = ClaudeAgentOptions(skills=["*"])

# Replacement
fixed = ClaudeAgentOptions(skills="all")
```

**Related symptom: MCP servers you did not pass in.** A session may pick up MCP servers from project, user or global MCP configurations. Version 0.1.74 added `strict_mcp_config` for this case. Set it to `True` and the CLI that the SDK runs ignores those three configuration levels and uses only what `mcp_servers` contains, so the server set is fully deterministic.